When a user mentions fluent, ServiceNow, or the now-sdk, or asks for edits inside a fluent application, the ServiceNow SDK plugin for Claude has a skill that is meant to apply. These triggers come from the skill's own description on the plugin's Claude marketplace listing. The skill appears there under "What's included", and its name is now-sdk.